**Handoff note: why the contract-review agent's Claude API requests look the way they do**

You are inheriting four settings that may seem odd. Each has a reason.

**The prompt ends with a sample answer.** Visible length is set by describing the exact output shape, and an example makes the description concrete:

```
Reply with one line per clause: the clause number, then OK or a one-sentence concern.
Example: 4 - Renewal term is missing.
If the document cannot be reviewed, reply <CANNOT_REVIEW>.
```

**`<CANNOT_REVIEW>` is registered as a stop sequence.** When a file is not something the agent can review, the model emits that sentinel and generation halts there. Without it, we would pay for paragraphs explaining why the review could not go ahead.

**`max_tokens` is 64,000 and the response is streamed.** The cap is a backstop, not a length control: the prompt shortens the answer, effort shortens reasoning, and the stop sequence handles early exits. Streaming goes with a cap of this size, and it should stay on if you raise the cap toward the model's maximum output because one truncated review has become costly. If the Effort parameter page recommends a different cap for the model you use, take that one.

**Nothing disables or budgets `thinking`.** Some current Claude models reject either configuration with a 400 error. If the reasoning seems too long, lower `output_config.effort` and rerun the evaluation set. Should you still want to edit `thinking`, first confirm what the target model accepts, and confirm it again whenever the model changes.